**Q: Don't I need a finished disclosure document before I can run the invention screen in the ip-legal plugin?**

No. The `/ip-legal:invention-intake` command, from Anthropic's claude-for-legal repository, accepts a pasted disclosure, a description, just a title, or nothing at all:

```
/ip-legal:invention-intake
```

A described disclosure looks like this:

```
/ip-legal:invention-intake "a new cache-eviction algorithm that uses a learned model rather than LRU; conceived Q1 this year, not yet disclosed, engineering prototype in internal staging"
```

If no disclosure is supplied, the skill asks seven intake questions in one batch and waits. They cover what the invention is, the problem it solves, how it differs from what came before, the inventors, public disclosure, status, and technology area.